Civic IQ, the Claude marketplace listing for companies selling to US state and local government, searches more than solicitations and contacts. It can also search public contracts and purchase orders, find government agencies near a location, and return signals from the user's saved Civic IQ digest workspaces. Contracts, nearby agencies and digest workspaces are all part of Civic IQ's paid plans, not its free plan.